**Q: Agent versus session in Claude Managed Agents keeps tripping me up. For a multiagent setup in Python, which settings live where?**

The agent carries `multiagent`, `model`, `system` and `tools`, all set through `client.beta.agents.create`. The session carries `environment_id`, `async_tools` and `budget`, passed to `client.beta.sessions.create` together with `agent=agent.id`. Both calls are beta. With `env` as an existing environment:

```python
agent = client.beta.agents.create(
    name="Research assistant",
    model="claude-opus-5-6",
    system="Delegate independent sub-questions to copies of yourself. When dozens of sources need reading, start a workflow run.",
    tools=[{"type": "agent_toolset_20260401",
            "default_config": {"permission_policy": {"type": "auto"}},
            "configs": [{"name": n, "enabled": True} for n in ("web_fetch", "web_search")]}],
    multiagent={"type": "multiagent_20261001",
                "subagents": {"type": "enabled", "predefined_agents": [{"type": "self"}]},
                "workflows": {"type": "enabled"}},
)

session = client.beta.sessions.create(
    agent=agent.id, environment_id=env.id, async_tools={"type": "enabled"},
    budget={"type": "limit", "max_list_cost": {"amount": "2500", "currency": "USD"}},
)
```

The budget's `amount` is in cents, so this cap is $25.00.